**Message cards in the Zoom Team Chat Chatbot API**

"Message cards" is the common name for the card-like JSON structure that Zoom Team Chat Chatbot API messages use. The description comes from the team-chat skill of the partner-built Zoom plugin for Claude, kept in the anthropics/knowledge-work-plugins GitHub repository. That plugin helps with planning, building and debugging Zoom integrations. Its team-chat skill covers the structure in a concept page titled "Message Card Structure (Chatbot API)", which points to `../references/message-cards.md` for the component reference.